**Four endings for a refused stream: a trace in TypeScript**

`betaRefusalFallbackMiddleware()` is the beta middleware in the Claude TypeScript SDK that retries a refused message on models you list. Suppose the list holds entries A and B, and a streamed reply stops midway with `stop_reason: "refusal"`. What follows depends on the credit token, a value that the refusal can carry and that the middleware sends with the retry.

*Ending one: A takes over.* The refusal has a token, which all seven SDKs with the middleware (Python, Go, PHP, TypeScript, C#, Java, Ruby) treat as grounds for a retry. No second stream opens. A's events flow into the existing one, so your handler sees a single `message_start`, then a `fallback` block marking the handover, and finally a `message_delta` that holds `usage.iterations`. If the refusal allows it, A picks up the partial output where it stopped. Should the API reject that continuation form, the middleware resends the retry once without it.

*Ending two: A's request fails.* The middleware skips A and passes the token along to B.

*Ending three: both requests fail.* No entry is left, and the refusal reaches your code.

*Ending four: no token.* Output had already begun, and in that situation no SDK retries a tokenless refusal. It comes straight to you.

TypeScript reports a streamed refusal that reaches your code through the `onError` option, whose `kind` is `no_credit_token`, `chain_exhausted`, or `request_failed`. By default it logs the error. A parser for these streams should accept several `fallback` blocks, because each handover adds one.